**Test a Telemetry Destination (Claude API)**

Test a Telemetry Destination is the Claude API endpoint that sends one test span to a registered OpenTelemetry destination and reports the destination's answer:

```
POST /v1/organizations/telemetry_destinations/{destination_id}/test
```

The span is named `anthropic.test`. It is sent with the headers registered for the destination. The API sends it once and makes no retries, so the reported answer comes from that single attempt.